**Between the two applies of a Claude Tag channel removal: checklist?**

First apply done, deletion protection off. What comes before the destroy?

**Answer:** Do two things, in this order, before the second `terraform apply` destroys the `anthropic_beta_claude_tag_slack_channel` resource.

1. Check the channel in claude.ai. Removal also deletes configuration that Terraform doesn't show, such as the channel's list of plugins.
2. Export any transcripts that you must keep. Transcripts name the channel by its agent ID, so look for that identifier.

After that, delete the resource block and run `terraform apply` again. Removing the channel can't be undone: its settings, sessions, memory, and other Claude Tag data are deleted. The Claude Tag API behind this resource is in beta and available to Claude Enterprise organizations only.